**Why a mod's content appears as a sidebar in one terminal and above the prompt in another**

Someone running a Claude Code mod (a plugin with hook code) may see its content next to the transcript when the terminal is wide and fullscreen, then find it inside a frame above the prompt in a narrower terminal. Both are the same thing, a pane. The sidebar layout needs a wide fullscreen terminal, and the framed region above the prompt is the layout used otherwise.